**How a plugin affects your machine and Claude's behavior**

Steering how Claude uses its existing tools is one way a Claude Code plugin has an effect, and it does so through skills, commands, and agents, which are placed in Claude's context as instructions. Running code with your user privileges is the other way, and the components responsible are hooks, monitors, mods, MCP servers, LSP (language) servers, and `bin/` executables. A single plugin can contain components from both groups, which is why a review before installation should look at each.